**Decision guide: the next step after a job change or signal in the Common Room watchlist skill**

The watchlist skill in the Common Room plugin (partner-built, in anthropics/knowledge-work-plugins) monitors a seller's accounts and champions and proposes a next step for each change. Several of those steps hand off to other skills in the plugin: account-research, compose-outreach and contact-actions.

**What is the fit?** A champion who moved is rated Strong, Possible or Poor. The rating weighs the new company against the company context, meaning what the user's company sells and who it sells to (its ICP), and it also weighs the seniority of the new title. The skill names the fields that decided the rating.

**Is the new company a customer, or does it have an open opportunity?** If either is true, the step is to tell the account owner. No sequence starts without that owner.

**Is the fit Strong and the company not a customer?** The champion and the new company are saved, and the champion is then enrolled in a champion-moved sequence through contact-actions.

**Is the fit Possible?** The champion is saved and added to a segment named "Champions — moved" for review.

**Did a buyer or champion leave a watched account?** The account gets a note, and account-research runs a buying committee check.

**Did intent or engagement spike?** Two routes are offered. The seller can research the account with account-research, or draft outreach to the person who is engaging with compose-outreach.